A sales coach keeps seeing drafts that open with a vague remark about the market or a reminder that the recipient is already a customer. She wants openers built on something the person really did.

The compose-outreach skill in the Common Room plugin sets a rule for this. Claude picks the 1–3 strongest hooks, a hook being the reason for reaching out, and ranks them on three criteria:

- Recency: the last 7–14 days.
- Specificity: a concrete action they took.
- Relevance: the connection to what the user's product delivers.

The skill's examples of a specific hook are a community question or a new hire wave. It rules out "I noticed you're a customer" and industry trends as not specific. Claude then writes the email, call script and LinkedIn message from the hooks that rank highest.